**Troubleshooting: missing task results under MCP SEP-1686**

These entries apply to implementations of SEP-1686 (Tasks), a Model Context Protocol (MCP) proposal created on 2025-10-20 and kept as a historical record of the experimental tasks feature in the `2025-11-25` specification. The requestor attaches a task to a request and fetches the outcome later from the receiver.

**`tasks/result` returns an error.** Check the status with `tasks/get`. Receivers MUST return results only for a `completed` task and MUST answer with an error in every other status. For `submitted`, `working` or `input_required`, the result is not ready yet. For `failed`, `cancelled` or `unknown`, retrying cannot help, because these statuses are terminal like `completed` and MUST NOT change.

**The status is `unknown`.** The receiver hit an unexpected error condition and used the fallback state. If you maintain the receiver, report `failed` with an error message where possible, as receivers SHOULD.

**A result was available earlier and is now gone.** Repeated `tasks/result` calls are allowed only while the task remains available. `keepAlive` is the time in milliseconds that results are kept after completion, and the receiver MAY override the value you requested. The actual duration MUST appear in `tasks/get` responses, with `null` meaning unlimited. After a task is `completed`, `failed` or `cancelled` and that duration has passed, the receiver MAY delete it along with its results.

**No task seems to exist.** A receiver without task support for that request MUST process it normally and ignore the task metadata in `_meta`. Even a task-capable receiver MAY support only some request types. No `notifications/tasks/created` arrives from a receiver that ignores the metadata, so wait for the ordinary response.